Charging a department for its claude.ai project work calls for the figure that reflects discounts but not credits. In a Claude Enterprise cost report by project and project tag from the Usage and Cost Analytics API (beta), that figure is `amount`, and it can differ from the invoice. The list-price cost sits beside it as `list_amount`. Organizations on a seat-based Enterprise plan will find seat-covered usage in neither field.